**Q: Once AI tools had spread around Canva, the company's next step was measuring the payoff, wasn't it?**

It was. Anthropic's customer story reported that Canva was shifting from "AI everywhere" to "AI impact." The stated purpose of the shift was to better quantify the productivity gains and business benefits of the company's AI investments. The story presented this as the direction ahead, following a period in which Canva had encouraged employees to test, learn and experiment with AI tools, including Claude for Work. It described the change as under way and gave no results from the measurement effort.